Lucía runs a Claude Agent SDK job on two Macs in her design studio, and the login keychain is locked on both while the job runs. On one Mac, an MCP (Model Context Protocol) server that demands authorization shows `needs-auth`. On the other, the same server shows `failed`.

The Claude Code version can explain the mismatch. Before Claude Code v2.1.307, the SDK reported `needs-auth` when a Mac's login keychain was locked. From v2.1.307, that case is reported as `failed`, with an `error` in the server's `McpServerStatus` entry starting with `Couldn't read the stored credentials` or `A request to MCP server`, meaning Claude Code couldn't read its credential store. On an older version, `needs-auth` may therefore point to a locked keychain. Either way, the run continues without the server's tools.